At a food-delivery startup, two Azure jobs use Claude: a menu digitizer and a courier-message rewriter. The on-call runbook needs a step for cutting off either job during an incident without interrupting the other, and the first draft has both jobs sharing one access rule.

Workload Identity Federation grants Claude API access through federation rules, each matching claims in a Microsoft Entra token. The preferred layout is a separate rule for each managed identity instead of one rule that authorizes several. A single workload's access can then be revoked while the others keep working.

The team creates two rules. Each sets `claims.oid` to one managed identity's full object ID, pins `claims.tid` to the tenant ID, and sets `audience` to the exact `aud` value from a decoded token. If the digitizer's Entra token leaks, the runbook says to disable the digitizer's rule, and courier messages continue.